**Worked example: a foreign-trained attorney sets up the law-student plugin**

Suppose an attorney trained outside the United States is preparing for a US bar exam and runs `/law-student:cold-start-interview`, the setup skill of Anthropic's claude-for-legal law-student plugin.

Part 1 normally asks for year (1L, 2L, 3L, LLM), school type (T1/T2/T3/T4), this semester's classes with exam format and syllabus position, and bar jurisdiction and target date if known. In this example only the bar question applies cleanly, and the attorney says so. The skill covers this case by name, and it directs Claude to invite a description in the user's own words: what they are studying, what the schedule looks like and what is on the horizon. Claude is to build the practice profile, the file that later skills read, from that account and flag which template fields were filled, adapted or left empty. The skill's rationale is that "a profile built from a forced fit is worse than a sparse profile built from what's actually true."

Part 3 asks what comes easy, what's hard and what keeps going unstudied. The attorney names one avoided subject, which will get extra time and drills through `/law-student:study-plan` and `/law-student:bar-prep-questions`.

At the materials stage the attorney shares three MBE question sets and no outlines. The target is 10-20 items, and anything under 10 earns a `LIMITED DATA` flag. A count of 3 or fewer, as here, brings the strong caveat that skills will be generic until more is added. Because no outlines came in, the skill has Claude offer a starter outline skeleton for the most-avoided subject, in the format the attorney described. It can be edited, and it seeds the outline builder for future runs.